**Q: Our organization uses fast mode in Claude Code, and we're moving everyone behind an LLM gateway. My test message went through, so is there anything separate to check for fast mode?**

Yes, add one step to your rollout verification. On a developer machine, start `claude` and run `/fast`. Watch for whether Claude Code reports fast mode as unavailable or disabled. If it does, note the exact message and look up its fix in Claude Code's guidance on using fast mode behind proxies and LLM gateways.

This check is for organizations that use fast mode. It comes in addition to the streaming request test, sending a message in `claude`, and finding that message in the gateway's logs.